In `/alts-brief`, a skill in Anthropic's Claude for Financial Advisors plugin, the read of the alts platform is time-bounded in parts, and the dispatch states the window for each part. Recent activity covers the lookback window, which ends at the advisor's cutoff date if one was given. Commitment, called-to-date, paid-in, unfunded, each position's cumulative cash flows and the platform's performance metrics are inception-to-date. NAV (net asset value) is the latest figure the platform reports.